A market researcher is getting a new laptop and wants to bring along the work she did in Claude Desktop. She has begun copying old conversations into documents one at a time.

Her administrator can enable an export instead. Claude Desktop v1.32352.0 (2026-08-17) added the boolean subfield `claudeAiImport.exportEnabled`, which defaults to `false`. When it is on, users can export that computer's chats, Cowork tasks and Code sessions from Settings > Import & export as a zip that another install can import.

The subfield has no effect unless `claudeAiImport.enabled`, the switch for history import, is also `true`, and that one defaults to `false` too. In JSON configuration the administrator therefore sets both:

```json
{
  "claudeAiImport": {
    "enabled": true,
    "exportEnabled": true
  }
}
```

The researcher then exports the zip on the old laptop and imports it on the new one.